Sofia, a backend engineer at a travel startup, has a storage ID starting with `estrg_` and wants to connect it to a workspace, and later perhaps disconnect it.

In the Anthropic Terraform provider (public beta), External Storage is attached through the `inference_data_privacy` block of `anthropic_beta_workspace`, which sets where retained inference data and transcript copies go. It needs `efs-2026-10-01` in `betas` and an organization that Anthropic has enabled for External Storage. To attach, she writes:

```terraform
safeguards_storage = { external = { external_storage_id = "estrg_..." } }
```

`transcripts_storage` takes the same form, and either member can be set alone. To detach, she sets the member to `{ internal = {} }`. With zero data retention, `safeguards_storage` is set to `{ none = {} }` instead. An attach or a detach takes effect some time after the apply, not at the moment it finishes.